**Field mapping: from a customer row to `external_user_details` in the Claude API**

A platform registers its customers as user profiles through `POST /v1/user_profiles`. The `external_user_details` object in the request body describes the customer in the platform's own terms. It is not accepted under the legacy `user-profiles-2026-03-24` and `user-profiles-2026-08-18` beta headers.

Consider a food bank in Canada stored as row `cust_4821`, whose account the platform has paused over an unpaid invoice.

| Database value | Field | Value sent | Rule |
|---|---|---|---|
| Row key | `reference_id` | `cust_4821` | 1 to 255 characters; Anthropic neither interprets it nor enforces uniqueness |
| Canada | `country` | `CA` | Upper-case ISO 3166-1 alpha-2 code for the entity, not the platform; only the two-uppercase-ASCII-letter form is checked |
| Charity | `entity_type` | `non_profit` | Alternatives are `individual`, `business` and `government` |
| Paused | `account_status` | `suspended` | Restricted by the platform, which may restore it |
| Email and name | `email_hash`, `name_hash` | Hashes the platform computes | 1 to 255 characters each |

```json
{
  "access_type": "passthrough",
  "external_user_details": {
    "reference_id": "cust_4821",
    "country": "CA",
    "entity_type": "non_profit",
    "account_status": "suspended",
    "email_hash": "b7e1c04f9a32",
    "name_hash": "51d8a6e027cc"
  }
}
```

Here `passthrough` marks a customer to which the platform resells Claude access.

The pause maps to `suspended` because the account may come back. An account the platform has barred would be `blocked`, and one that is neither restricted nor barred would be `active`.

For the two hashes, the platform selects its own hash function. Anthropic prescribes none and treats the results as opaque strings.